A parcel-tracking helper has Claude open carrier pages whose addresses carry details in the query string, such as an order reference. The developer has set up the Claude API's web fetch tool as `web_fetch_20250910`, a version eligible for Zero Data Retention (ZDR), and assumes that those URL values are therefore stored nowhere.

That assumption goes too far. Web fetch is a server tool: the API retrieves the page when Claude asks for it, and the request reaches a site run by someone else. The publisher of that site might keep any parameters passed in the URL. This remains possible even when web fetch is configured in a ZDR-eligible way.

In practice, the developer treats every value in a fetched URL as something the carrier's site may retain, and decides on that basis which details belong in the addresses that Claude fetches.